For the toughest challenges, where the highest available capability is needed, Anthropic offers a tier above Claude Opus. A team should use it only when the added capability justifies paying more than Opus would cost, and should keep other work on lower tiers. This top tier is Claude Fable, Anthropic's most capable model yet. Its current release, Claude Fable 5.1, has the API model ID `claude-fable-5-1`.